Two services at a security consultancy are due for an upgrade. The log-analysis service runs on Claude Mythos 5, and the proposal-drafting service runs on Claude Opus 5. The engineer wants the exact strings to put in each Messages API request.

The log-analysis service moves to Claude Mythos 5.2, and the drafting service moves to Claude Fable 5.2. In Python:

```python
# Log analysis
model = "claude-mythos-5"  # Before
model = "claude-mythos-5-2"  # After

# Proposal drafting
model = "claude-opus-5"  # Before
model = "claude-fable-5-2"  # After
```

Claude Mythos 5.2 is available only to organizations verified through Anthropic's verification programs, such as the Cyber Verification Program, so the consultancy confirms its access before switching IDs. The new name is one step of several: both 5.2 models also reject forced `tool_choice` and `thinking: {type: "disabled"}` with a 400 error.